Funnel analysis, as the `sql-queries` skill in the data plugin of Anthropic's knowledge-work-plugins repository writes it, first gives every user a 0 or 1 flag for each step, grouped by `user_id`. The outer query sums those flags and divides each step by the one before it. `NULLIF` in the denominator guards against division by zero.

```sql
WITH funnel AS (
    SELECT
        user_id,
        MAX(CASE WHEN event = 'page_view' THEN 1 ELSE 0 END) as step_1_view,
        MAX(CASE WHEN event = 'signup_start' THEN 1 ELSE 0 END) as step_2_start,
        MAX(CASE WHEN event = 'signup_complete' THEN 1 ELSE 0 END) as step_3_complete,
        MAX(CASE WHEN event = 'first_purchase' THEN 1 ELSE 0 END) as step_4_purchase
    FROM events
    WHERE event_date >= CURRENT_DATE - INTERVAL '30 days'
    GROUP BY user_id
)
SELECT
    COUNT(*) as total_users,
    SUM(step_1_view) as viewed,
    SUM(step_2_start) as started_signup,
    SUM(step_3_complete) as completed_signup,
    SUM(step_4_purchase) as purchased,
    ROUND(100.0 * SUM(step_2_start) / NULLIF(SUM(step_1_view), 0), 1) as view_to_start_pct,
    ROUND(100.0 * SUM(step_3_complete) / NULLIF(SUM(step_2_start), 0), 1) as start_to_complete_pct,
    ROUND(100.0 * SUM(step_4_purchase) / NULLIF(SUM(step_3_complete), 0), 1) as complete_to_purchase_pct
FROM funnel;
```